# How to check a Claude Code cloud setup after 2.1.314

The release notes for Claude Code 2.1.314 (October 30, 2026) listed three cloud session changes that are worth a pass through your configuration.

1. **Rerun Test connection for GitHub Enterprise.** Open admin settings and use Test connection. The release improved it to make a second test, which connects the way cloud sessions do, and to warn you when that second test fails. A warning therefore concerns the kind of connection that cloud sessions make.

2. **Stop treating a running session as proof that setup worked.** A setup script that exited with an error used to make a cloud session fail to start. Version 2.1.314 changed cloud sessions from the web, desktop and mobile apps to start anyway. After you edit a setup script, start a session from one of those apps and confirm that whatever the script was meant to prepare is present.

3. **Review the plugins on your claude.ai account.** Scheduled task runs in Anthropic's cloud were improved to load the plugins that are enabled on your claude.ai account. If a scheduled task depends on a plugin, confirm that the plugin is enabled on that account. Look over the rest of your enabled plugins too, since those runs load them.

Keep the scope of each change in mind. The first belongs to GitHub Enterprise connections in admin settings, the second covers sessions from the web, desktop and mobile apps, and the third covers scheduled runs that execute in Anthropic's cloud.